# How to audit enum read-backs before moving to Claude PHP SDK v1

Version 1 of the Claude API PHP SDK changes what an object holds after you give it an enum case. A case is a named member such as `AllowedCaller::DIRECT`, and its value is what `AllowedCaller::DIRECT->value` returns. Earlier versions kept a case exactly as you passed it. Version 1 stores the value, which matches the types that the properties already declare.

**1. Leave your inputs alone.** `with()` and setters such as `withAllowedCallers()` accept a case or its value, as before.

**2. Skip request and response handling.** The JSON that the SDK sends to the Claude API is the same, and objects that the SDK builds from a response do not change.

**3. Find the affected pattern.** Look for code that sets a property with a case, reads the property back later, and compares the result with a case.

**4. Confirm the behavior with a short script on v1.**

```php
$tool = CodeExecutionTool20250825::with(allowedCallers: [AllowedCaller::DIRECT]);

var_dump(in_array(AllowedCaller::DIRECT, $tool->allowedCallers, true));
// false

var_dump(in_array(AllowedCaller::DIRECT->value, $tool->allowedCallers, true));
// true
```

**5. Rewrite each match to compare with `->value`.** The second line above is the form that works in v1.

**6. Test the outcome of each comparison.** The old check throws nothing. It evaluates to false and your code takes the other branch, so a test run that only watches for exceptions will pass. Assert on the boolean result, or on the behavior that depends on it.